Ingrid wrote a set of reusable instructions for her team's release process and wants to know whether people run them deliberately or Claude picks them up unprompted. Her survey got three replies.

Those instructions are skills, and Claude Code's OpenTelemetry export logs `claude_code.skill_activated` each time one is invoked, whether Claude calls it through the Skill tool or a person runs it as a `/` command. Three attributes help her:

- `invocation_trigger` shows how the skill was triggered: `"user-slash"`, `"claude-proactive"` or `"nested-skill"`.
- `skill.source` shows where it was loaded from, for example `"bundled"`, `"userSettings"`, `"projectSettings"` or `"plugin"`.
- `skill.kind` is `"workflow"` for a workflow skill and is absent for any other skill.

Comparing `"user-slash"` with `"claude-proactive"` counts answers her question. To see her own skills by name instead of as `"custom_skill"`, she needs `OTEL_LOG_TOOL_DETAILS=1`.